Twenty minutes into a refactoring job, a developer realizes the agent should also update the tests. Another user event sent to the running session guides the agent while it works. Had the developer decided that the whole approach should change, interrupting the agent would be the way to redirect it. These two controls, steer and interrupt, are part of Claude Managed Agents (beta), where events are the messages between application and agent.